**Beta headers on Claude Platform**

Beta headers give access to experimental features and new model capabilities before they become part of the standard API. One example is `compact-2026-09-04`, required for background compaction, which summarizes a Messages API conversation while it continues on select models. In the Python SDK, the value is passed in the `betas` list:

```python
import anthropic

client = anthropic.Anthropic()
response = client.beta.messages.create(
    model="claude-opus-5-6",
    max_tokens=8192,
    betas=["compact-2026-09-04"],
    messages=[{"role": "user", "content": "Which fields should Recipe have?"}],
)
```